**Q: I'm fairly new to this. When the tool runner summarizes my conversation, can I tell it what must survive the summary, like URLs my agent collected?**

You can. In the Anthropic Python SDK tool runner, created with `betas=["compact-2026-09-04"]`, the method `compact_before_next_turn()` accepts the same config object that the `compaction` param of `messages.create()` accepts. Compaction means replacing earlier messages with a summary, and that config is where you supply your own summarization instructions:

```py
runner.compact_before_next_turn({"type": "summarize", "instructions": "Keep the page URLs found so far."})
```

If you call the method a second time before the scheduled compaction has run, the newer call replaces the pending one. The two don't stack, so the config from your latest call is the one that gets used.